**The `connect` subcommand of `ant beta:sessions`**

Among the commands of the `ant` CLI, `ant beta:sessions connect` is the one that joins your terminal to a Claude Managed Agents session that already exists. It first loads the session's transcript and then keeps adding to it live while the agent works. The connection also accepts input: you can send the agent a message, interrupt it, or allow or deny a tool call that is held for approval. It needs CLI version 1.32.0 or later.

```bash
ant beta:sessions connect sesn_011CZkZAtmR3yMPDzynEDxu7
```